Help with creating prompts came to Anthropic's Developer Console about two months before help with testing and comparing them. On May 10, 2024, developers got a tool for guiding Claude to produce high-quality prompts, called the prompt generator. On July 9, 2024, they also got a way to have Claude produce test cases and a way to view results from different prompts together, namely automatic test case generation and the output comparison mode.